**Requirements triage: six feature requests for Claude API agents**

A platform team decides, request by request, whether an agent on the Messages API can use the SDK tool runner (beta), which automates the call-execute-reply loop, or needs a manual agentic loop. The runner is the default. These six requests all departed from it.

| Request | Reason for a manual loop |
|---|---|
| An editor confirms each `publish_post` call | Human-in-the-loop approval |
| Every turn is written to the team's own log format | Custom logging |
| `restart_job` executes only when a condition holds | Conditional execution |
| Requests travel over a custom transport | Control that the runner doesn't expose |
| The agent shares its loop with unrelated queue work | Flow that doesn't fit per-turn hooks |
| A slow export is answered at once with `status: "running"` | Async tool, unsupported by the runner |

The first three rows are the cases for which Anthropic's tool runner page recommends a manual loop.

The fourth row belongs to a family. A request shape that the SDK cannot build lands there too, as does per-token streaming on an SDK whose runner doesn't support it.

The fifth concerns structure: the runner lets you step in once per turn, and interleaving other work mid-loop doesn't map onto that. A team that simply declines a beta dependency has an equally valid reason, since the runner is in beta in all seven SDKs that ship it (Python, TypeScript, Java, Go, Ruby, PHP and C#).

The sixth leaves no choice. The export agent's loop must be hand-written, and it must continue past `end_turn` while the export is running so that the result can be delivered.